**Deciding whether HD Video Upscaler fits a task**

The questions below help a person judge whether HD Video Upscaler, a plugin in the Claude marketplace, matches a piece of video work. Upscaling here means raising the resolution of an existing video.

**Where is the video kept?** HD Video Upscaler takes its input from the user's MegaScenes library, so the case it is described for is a clip held there. The upscaled version is saved back to the same library.

**Is the goal a multiple or a fixed resolution?** Someone who thinks in multiples can have the video upscaled 2x or 4x. Someone who needs a particular output resolution can aim for 1080p, 1440p or 2160p instead. An editor who wants a MegaScenes clip at 1440p, for example, would choose that target, while one who wants the larger of the two factors would choose 4x.

**Should the picture be sharpened or redrawn?** The plugin relies on Topaz or SeedVR2 upscalers. Its marketplace listing says that these sharpen the footage that is already there without redrawing it. A task that calls for redrawn footage therefore falls outside what the listing describes.

**Do timing and audio need to stay as they are?** According to the listing, the video keeps its length, sound and frame rate through the upscale. This suits work in which the duration, audio and frame rate should match the original. A person hoping for a different frame rate or running time would not get it from the upscale as listed.

The plugin's page is claude.com/marketplace/plugins/hd-video-upscaler.